**Q: Before Claude can answer anything from Fullstory, we'd have to instrument every click and form ourselves, wouldn't we?**

Not for many questions. According to its Claude marketplace listing, Fullstory autocaptures a range of behavior, meaning it records it without you adding tracking for each item. The listing names clicks, page views, form inputs, console and network errors, and frustration signals, specifically rage clicks and dead clicks. Because of that, Fullstory says many questions need no instrumentation at all. Note the wording: the claim covers "many questions," not every question you might ask Claude.